**Q: I've heard the claude-tag-data-viz graphing skill restricts Claude to a fixed menu of lines, bars, pies and scatters. True?**

No. The graphing skill in Anthropic's claude-tag-data-viz plugin says that the data's shape, count and meaning drive the choice, and it offers starting points. Trends over time suit lines or day bars, ranked categories suit horizontal bars, parts of a whole with few slices can be a pie, and correlation suits a scatter. It then states that nothing limits Claude to those: stacked areas, dual axes, small multiples and annotated thresholds "are all just code you write." Claude writes the plotting code itself under this skill, so the listed types are guidance and not a menu.